**Q: On long clinical notes I've started worrying more about missed items than invented ones. Does Anthropic's clinical-note-extract skill see it that way too?**

It does. The skill's `failure-modes.md` catalog, in the anthropics/healthcare repository, states that on long inputs the dominant error is omission, not hallucination. It files this under failure mode 6, silent output truncation: asked to "list all X", the model returns a subset and presents it as complete. Nothing in the output signals that items were dropped. The guard is not one of the numbered worker rules. It is the completion report produced by the orchestrator, which coordinates the per-note workers, at step 4 of `SKILL.md`.